Sofia's plugin is meant to fix formatting in source files and run a linter, but her test sessions need to change files and execute commands to prove it, which read-only tools can't do.

In `claude plugin eval` (Claude Code v2.1.269 or later), the `--allow-tools <tools...>` option grants tools beyond the read-only set. Examples are `Bash`, `Write`, and `Edit`. For the tools of an MCP server that belongs to a plugin, the pattern is `"mcp__plugin_<plugin>_<server>__*"`.

```bash
claude plugin eval . --allow-tools Bash Write Edit
```

Sofia writes the target, here `.` for the current directory, ahead of `--allow-tools`, because a target placed after that option can be read as a tool name.